One request separated 86% from 91% in Anthropic's August 2026 measurements of a Claude Sonnet 5 triage agent with the 5-minute cache. Changing effort and adding a tool on the request that set off the first compaction (the conversation summary) left 86% of prompt tokens coming from the cache. Waiting until the very next request gave 91%, equal to sessions that changed nothing. Edits at requests 12 and 17, mid-session, gave the lowest figure, 85%. These percentages are cache reads divided by prompt tokens.